Release tags for Claude Code plugins take the form `{name}--v{version}`, combining the plugin's name and its version number. An author doesn't have to type that tag by hand. Open a shell in the directory that holds the plugin and let Claude Code's tagging command build it:

```bash
claude plugin tag
```

Getting the tag onto `origin` takes one more flag on the same command, `--push`.